Two habits keep a folder of plugin zips from the Claude Enterprise Plugins API reliable. The first is opening every archive after it arrives: status `200` can accompany an incomplete transfer, and no archive size is given in the response to compare against. The second is choosing file names that combine the plugin ID with the version ID. The name suggested by the server comes from the plugin's name, so it does not distinguish one download from another. That suggested name is the one carried in the `Content-Disposition` header of `GET /v1/organizations/plugins/{plugin_id}/versions/{version}/content`.